**True or false: permissions and interrupts in Claude Managed Agents**

Each claim below concerns a client driving a Claude Managed Agents session with the TypeScript SDK (`client.beta.sessions`).

*"Only tools set to `always_ask` ever need the client's approval."* False. A tool with `permission_policy: { type: 'auto' }` also yields `evaluated_permission === 'ask'` when the server reaches no determination. The event's `evaluated_permission` reflects both situations, which makes it a better test than the configured policy.

*"A call that the server denies under `auto` pauses the session."* False. The agent receives an error tool result and the session keeps running. The event shows `evaluated_permission === 'deny'`, with `'high_risk'` or `'indeterminate'` in `evaluation.evaluated_permission.reason_code`.

*"The client can overrule that denial by confirming the call."* False. Server-denied calls stay outside the confirmation flow, so sending `user.tool_confirmation` (the client's allow-or-deny event) for one produces a 400.

*"An interrupt is sent like any other event."* True:

```ts
await client.beta.sessions.events.send(session.id, {
  events: [{ type: 'user.interrupt' }],
})
```

*"The session halts as soon as the interrupt is sent."* False. It continues to a safe boundary before going idle. While a session is paused at its budget, the interrupt is accepted and ignored.

*"After interrupting, the first idle event means the work is over."* False. The client keeps looping with `for await (const event of stream)` and exits on `session.status_terminated`, or on `session.status_idle` when `stop_reason.type` differs from `'requires_action'`.

*"The `interrupt.ts` reference example checks the result afterwards."* True. It fires the interrupt upon seeing `span.model_request_start`, reads the stream until idle, and finishes by verifying with `sessions.retrieve()`.